**How should Ctrl-C and `SIGTERM` be wired up in a Python `EnvironmentWorker` for a Claude Managed Agents self-hosted sandbox?**

Route both signals to the worker task's `cancel` method. Cancellation lets the worker stop its in-flight work item and upload changed memory files before it exits; killing the process skips that cleanup. Inside your async function, with `worker` already built and `asyncio`, `contextlib` and `signal` imported:

```python
task = asyncio.create_task(worker.run())
loop = asyncio.get_running_loop()
for signum in (signal.SIGINT, signal.SIGTERM):
    loop.add_signal_handler(signum, task.cancel)
with contextlib.suppress(asyncio.CancelledError):
    await task
```

Awaiting the task keeps the process alive while the worker winds down. The `contextlib.suppress(asyncio.CancelledError)` block absorbs the cancellation error, so the function returns normally.